The URL handling policy in the Zoom plugin's iOS virtual-agent JS bridge patterns (Anthropic's knowledge-work-plugins repository) lists three routes for links. `WKNavigationActionPolicyAllow` is used for trusted in-app routes. `UIApplication.openURL` is used for a system-browser policy. A third route, an in-app browser, is optional, and `SFSafariViewController` is given as one example of it.